**`mcp_toolset` paired with a tunneled server in Python**

An `mcp_toolset` entry in `tools` refers to a Model Context Protocol (MCP) server through `mcp_server_name`, which matches the server's `name` in `mcp_servers`. This Python SDK request uses `claude-opus-5-6` and the `mcp-client-2025-11-20` beta to call a server behind an MCP tunnel on Claude Platform (research preview):

```python
import anthropic

client = anthropic.Anthropic()

response = client.beta.messages.create(
    model="claude-opus-5-6",
    max_tokens=1000,
    messages=[{"role": "user", "content": "Use the hello tool to greet tunnel."}],
    mcp_servers=[
        {
            "type": "url",
            "url": "https://echo.YOUR_TUNNEL_DOMAIN_HERE/mcp",
            "name": "echo",
        }
    ],
    tools=[{"type": "mcp_toolset", "mcp_server_name": "echo"}],
    betas=["mcp-client-2025-11-20"],
)

print(response)
```